# Reading the signals after setup reruns on a Docker Compose MCP tunnel

You deleted the stored certificate authority (CA) of a Claude Enterprise MCP tunnel on Docker Compose, one that the setup component had created, and ran setup again with a setup token. Four signals tell you whether to continue. Run the commands in the deployment directory.

**Signal 1: the signature check.**

```bash
sudo openssl verify -no-CApath -no-CAstore -CAfile data/ca.crt data/tls.crt
```

`OK` means the stored CA signed the stored server certificate. Any other result means you stop and revoke nothing. An install with your own CA checks differently: it pipes `sudo cat /path/to/mcp-tunnel/data/tls.crt` into `openssl verify -no-CApath -no-CAstore -CAfile ca.crt`, from the folder holding the new `ca.crt`, on the host where setup ran.

**Signal 2: the proxy log.** Rerun `docker compose logs --since 1h mcp-proxy` and look for `TLS certificate reloaded`. The line counts only when its time is later than the setup run. After 2 minutes without it, create the proxy and tunnel client containers again. Copy the new certificate to each host that you added.

**Signal 3: the fingerprint.** Print the CA fingerprint and set it beside the one recorded before the deletion. Identical values send you back: revoke nothing, check the procedure's conditions, and begin again at **Delete the stored CA**.

**Signal 4: the tool call.** With a changed fingerprint and the new server certificate on every added host, test the tunnel with a tool call. Helm installs wait at this point for old pods to disappear.

Hold on to the setup token through all four signals. After the test passes, an Owner revokes every setup token issued for this replacement under **Setup tokens**, skipping any already revoked. Deleting the `tunnel-setup` Secret applies only to Helm.